# The `virtual-agent/ios` Skill in the Zoom Plugin

Anthropic's knowledge-work-plugins repository on GitHub includes a partner-built Zoom plugin, a Claude plugin for planning, building and debugging Zoom integrations. The plugin's guidance is organized into skills, each written as a `SKILL.md` file. One of them, `virtual-agent/ios`, deals with integrating Zoom Virtual Agent into an iOS app through `WKWebView`, the web view in which the app shows the agent.

## Scope

The skill's description names four kinds of work it is meant for: script injection from Swift or Objective-C, message handlers, relaying `support_handoff`, and policies for routing URLs. Its front matter reads:

```yaml
name: virtual-agent/ios
description: "Zoom Virtual Agent iOS integration via WKWebView. Use for Swift/Objective-C script injection, message handlers, support_handoff relay, and URL routing policies."
user-invocable: false
triggers:
  - "virtual agent ios"
  - "wkwebview zva"
  - "support_handoff ios"
  - "zoomCampaignSdk:ready ios"
  - "wkusercontentcontroller"
```

The `user-invocable: false` line marks the skill as not user-invocable, and the `triggers` list holds the five phrases associated with it.

## The start of the integration model

According to the skill, the integration begins with the campaign URL, which the app loads in a `WKWebView`. Configuration reaches the page as the JavaScript value `window.zoomCampaignSdkConfig`, and the app injects it using `WKUserScript`. This is the script injection that the description mentions.

Message handlers make up the next part of the model. The skill has the app register handlers for three flows, which it calls exit, common and handoff. Official documentation for the iOS integration is at https://developers.zoom.us/docs/virtual-agent/ios/.